# Tutorial: the second request in a tool loop with progress updates

After Claude asks for a tool, the next Messages API request has to carry the history. This Python example uses `claude-opus-5-5` and turns on progress updates, the notes that Claude writes between tool calls. The feature is in beta, so the call is `client.beta.messages.create` with a `betas` list. The `tools` variable defines a `read_file` tool with a required `path` string.

```python
tool_use_id = "toolu_01D7FLrfh4GYq7yT1ULFeyMV"

response = client.beta.messages.create(
    model="claude-opus-5-5",
    max_tokens=16000,
    thinking={"type": "adaptive", "display": "updates"},
    betas=["thinking-display-updates-2026-08-18"],
    system="Before each tool call, say what you found and what comes next.",
    tools=tools,
    messages=[
        {"role": "user", "content": "Logins fail after an hour. Find out why."},
        {
            "role": "assistant",
            "content": [
                {
                    "type": "tool_use",
                    "id": tool_use_id,
                    "name": "read_file",
                    "input": {"path": "auth.py"},
                }
            ],
        },
        {
            "role": "user",
            "content": [
                {
                    "type": "tool_result",
                    "tool_use_id": tool_use_id,
                    "content": "from session import retry  # tokens last 3600s",
                }
            ],
        },
    ],
)
```

The assistant turn is Claude's first response. Here it holds only a `tool_use` block, but it always goes back whole: if it had thinking blocks, they would stay in it. The user turn after it answers the call, and its `tool_use_id` repeats the `id` of the `tool_use` block.

A response to this history might open with an update saying that auth.py's tokens last an hour and that Claude is checking whether session.py refreshes them. A `read_file` call on session.py would follow.

The system prompt asks for such a note before each call. Even so, `claude-opus-5-5` can omit the update or put a short remark in a text block, and the app has to cope with either outcome.